`predefined_agents` and `inline_agents` are the two optional settings that an enabled `subagents` member accepts in a `multiagent_20261001` config of Claude Managed Agents (beta). An enabled `workflows` member accepts the same pair. The first is a list capped at 20 entries. The second is `{type: "enabled"}` or `{type: "disabled"}` and defaults to enabled. Disabling `inline_agents` while the list is empty returns a 400, so this example names one agent:

```json
"subagents": {
  "type": "enabled",
  "predefined_agents": ["agent_abc123"],
  "inline_agents": { "type": "disabled" }
}
```